**Artifact panel shortcuts in Claude**

The artifact panel shortcuts work for every artifact that opens in the current artifact panel, which sits beside a Claude conversation and has a header of buttons above the artifact. Return (Enter on Windows) opens the artifact from the conversation. Tab moves between the header's buttons and then into the artifact. Shift+Tab moves back from the artifact to the header. In Safari, Tab can skip buttons and links, and Option+Tab is the substitute when it does.